**My MCP client polls for server updates and it feels wasteful. Is a proper push mechanism an official goal for anyone?**

Yes, it belongs to the Model Context Protocol (MCP) Tasks and Events Working Group. One of the group's success criteria is an accepted SEP, meaning a specification proposal that has been accepted, which defines the trigger/callback mechanism along with its subscription lifecycle. The group's mission describes this as a standardized callback mechanism, webhooks or similar, that lets servers push notifications when new data is available. The charter contrasts it with clients polling or holding an SSE connection open.